# Design note: instructions, conversation state and streaming in Claude API requests (beta parameters)

Every request in the Claude API's beta Message Batch endpoint (`POST /v1/messages/batches`) carries Messages API creation parameters in `params`. Three of these answer separate design questions: where instructions live, who holds the history, and how the response is delivered.

**Instructions.** Context and directions for Claude, such as a particular goal or role, belong in the optional `system` parameter. It is a top-level field beside `messages`, and its value is either a string or an array of text blocks.

**History.** The beta `thread` parameter uses server-held conversation state, called a Thread. The first request asks the server to keep the conversation's state under the response's `id`:

```json
{"thread": {"type": "create"}}
```

A later request resumes from a previous response by naming it, and sends only the new turn's messages:

```json
{
  "thread": {"type": "continue", "previous_message_id": "<id of the previous response>"},
  "messages": [{"role": "user", "content": "Now give a shorter version."}]
}
```

The application therefore has to retain the `id` of the response that it will continue from. The response shape is unchanged when `thread` is used.

**Delivery.** The `stream` boolean controls whether the response is streamed incrementally using server-sent events. Setting it to `true` makes the SDKs return a raw event stream. For the TypeScript, Python and Ruby SDKs, the recommended way to stream is `messages.stream()`, which sets `stream` on the caller's behalf and accumulates the events into the final message.